`user.custom_tool_result` is an event in Claude's Managed Agents and one example of a tool result that may hold `search_result` blocks, the format for retrieved text with a source and title. Every block inside it has to include `citations`. Set `enabled` to `true`:

```json
{
  "type": "search_result",
  "source": "https://example.com/article",
  "title": "Article Title",
  "content": [{ "type": "text", "text": "..." }],
  "citations": { "enabled": true }
}
```

The agent's `agent.message` events won't include citations even with this setting.